To see the sessions that users ran in Claude Code, Cowork and similar products, a Claude Compliance API client needs a listing that covers every organization its key is allowed to read. That listing comes from the endpoint named "List local sessions", called as a GET request on the path `/v1/compliance/apps/sessions/local`. Organizations outside the key's read access are not part of the result. Of the endpoint's two header parameters, `anthropic-version` has to be sent and `x-api-key` may be omitted.